**Need a minimal Python snippet: Claude Platform on AWS, inference kept in the US. Which client class, which argument?**

Use `AnthropicAWS` from the `anthropic` package, and pass `inference_geo="us"` to `messages.create`:

```python
from anthropic import AnthropicAWS

client = AnthropicAWS()
message = client.messages.create(
    model="claude-opus-5-6",
    max_tokens=1024,
    inference_geo="us",
    messages=[{"role": "user", "content": "Hello!"}],
)
print(message)
```

The client picks up `AWS_REGION` and `ANTHROPIC_AWS_WORKSPACE_ID` from the environment. This example targets Claude Opus 5.6. If you swap the model, stay on Claude 4.6 or later, since earlier models reject `inference_geo` with a 400 error. Requests in the US geography run in US data centers and are billed at a 1.1x multiplier. Organizations with a Zero Data Retention arrangement should confirm that it applies to Claude Opus 5.6 before calling that model.